Before a screenwriting-feedback tool adopts Claude Mythos 5.2 on Amazon Bedrock, its lead engineer ticks off requirements against a general list of what Bedrock supports. Everything looks fine, but she is reading a list that cannot answer her question.

Bedrock serves Claude Mythos 5.2 and Claude Fable 5.2 on the `bedrock-runtime` endpoint only. Bedrock's overall feature statuses therefore don't settle what these two models support. The `bedrock-runtime` endpoint's own page lists what that endpoint lacks, and her requirements need to be compared with that page.

Automatic prompt caching is the one exception, since it follows Anthropic's platform availability table. That table marks it GA on Bedrock but notes that top-level `cache_control` returns a 400 on `bedrock-runtime`. For screenplays that the tool resends, she should use explicit cache breakpoints with either model.